**Q: Our designers work in Figma. I believe Builder.io can connect to it and turn designs into code. Is that accurate?**

Yes. Builder.io is a visual development platform that transforms design into production-ready code using AI, and Figma is one of its integrations. It also integrates with any Git provider and with a team's backend, through MCP (the Model Context Protocol) and native integrations. Its listing in the Powered by Claude directory on claude.com says that it leverages Anthropic to help teams generate and edit UI components, accelerating how they build, iterate and ship digital experiences. The directory tags Builder.io as Creative content.